**What should a `zoom` implementation return?**

There is no separate zoom result to look for. When you write a driver for Claude's browser use tool with the beta browser toolset (Python or TypeScript SDK), `zoom` uses the same return type as `screenshot`. Either call puts a single image block in front of Claude. The shared type is `BetaScreenshotResult`.